**`createMcpExpressApp` options for deployment (TypeScript)**

`createMcpExpressApp` takes `host`, `allowedHosts` and `allowedOrigins` when a TypeScript Model Context Protocol (MCP) server moves beyond localhost. Entries in both lists are host names with no scheme or port, such as `mcp.example.com`. The address given to `app.listen` changes as well. The SDK doesn't check the `Origin` header without `allowedOrigins`, so pass an empty list if no browser client connects. Set this environment variable so Express doesn't send stack traces to clients:

```bash
NODE_ENV=production
```